# Comparing the Paired Types of Managed Agents Deployments

Several types in the Claude API's beta Deployments API come in pairs: a base type and a params type, whose name adds the suffix `Params`. The members of a pair describe the same concept, sometimes with a difference in detail.

**Schedules.** `BetaManagedAgentsSchedule` and `BetaManagedAgentsScheduleParams` both describe a recurring schedule. Each is a discriminated union, and cron is currently the only supported kind in either. The base type is the one described as having computed runtime timestamps.

**Cron schedules.** `BetaManagedAgentsCronSchedule` and `BetaManagedAgentsCronScheduleParams` are both 5-field POSIX cron schedules. The params type specifies literal wall-clock matching in the configured timezone, and the base type comes with computed runtime timestamps.

**Initial events.** An initial event is sent to a session immediately after that session is created. `BetaManagedAgentsDeploymentInitialEvent` and `BetaManagedAgentsDeploymentInitialEventParams` support the same three events, through differently named variants:

| Event | Base variant | Params variant |
|---|---|---|
| `user.message` | `BetaManagedAgentsDeploymentUserMessageEvent` | `BetaManagedAgentsUserMessageEventParams` |
| `user.define_outcome` | `BetaManagedAgentsDeploymentUserDefineOutcomeEvent` | `BetaManagedAgentsUserDefineOutcomeEventParams` |
| `system.message` | `BetaManagedAgentsDeploymentSystemMessageEvent` | `BetaManagedAgentsSystemMessageEventParams` |

**Session resources, by contrast.** `BetaManagedAgentsSessionResourceConfig` represents a configured session resource: a GitHub repository, a file or a memory store. It is defined by its relation to the input, which it echoes minus write-only credentials. Where the schedule types include computed timestamps, the resource config leaves something out, so write-only credentials given in the input do not appear in it.